**The task status lifecycle in MCP SEP-1686**

SEP-1686, a Model Context Protocol (MCP) proposal created on 2025-10-20, is kept as a historical record of the experimental tasks feature in the `2025-11-25` specification. Later protocol changes are not reflected in it. It defines a task as a durable state machine wrapped around a request. The *requestor* sends the request, and the *receiver* executes it and manages the task's status.

Every task MUST start in `submitted`. Receivers MUST then use only these transitions:

| Current status | Permitted next status |
| - | - |
| `submitted` | `working`, `input_required`, `completed`, `failed`, `cancelled`, `unknown` |
| `working` | `input_required`, `completed`, `failed`, `cancelled`, `unknown` |
| `input_required` | `working`, `completed`, `failed`, `cancelled`, `unknown` |
| `completed`, `failed`, `cancelled`, `unknown` | none |

No row leads back to `submitted`. A receiver MAY skip `working` and go straight from `submitted` to `completed` when execution finishes immediately.

The only loop runs between `working` and `input_required`. When the receiver sends a request of its own on behalf of the task, such as elicitation or sampling, it MUST move the task to `input_required` and MUST tag that request with `modelcontextprotocol.io/related-task` metadata. Once all required responses have arrived, the task MAY leave `input_required`, typically for `working`. With several related requests outstanding, it SHOULD stay in `input_required` until every one is resolved.

The four statuses in the last row are terminal and MUST NOT change again. Among them, `unknown` is a fallback for unexpected error conditions, and receivers SHOULD prefer `failed` with an error message when possible.